**Change your bucket: the Admin API requests involved**

Change your bucket is the procedure for moving a workspace to different customer-owned storage under Enterprise Frontier Safeguards (EFS, beta). With the Admin API, you register the new bucket, activate it, and send the attach request with the new bucket's ID. If `transcripts_storage`, the field for Safety Case and Transcript storage, names the old bucket, set it to the new ID in that same request. Don't detach the old bucket first, or new Sealed Safety Data can go to Anthropic-managed storage.